**Comparing model choices in a code modernization workflow**

Jonah Ezekiel and Lexie Tonelli's article "How to prepare for AI-driven code modernization projects" (Anthropic, September 23, 2026) discusses which models to assign to which work in a Claude Code modernization workflow. The advice turns on the certificate, meaning the conditions a change must meet to be considered correct in the target state. The article names Sonnet as an example without giving a version.

| Option | Where the authors place it | Condition or warning |
|---|---|---|
| Models like Sonnet, which balance cost and capability | Mechanical, high-volume work | The certificate fully checks that work |
| More intelligent models | Hard transformations, and the adversarial reviews that verify correctness | These models are kept for such tasks |
| Escalation from a less expensive model to a more expensive one | Cases where the cheaper model fails to meet the certificate | Retry rates need careful analysis during the pilot |

The warning on escalation is about total spend. Several cheap attempts can cost more than a single expensive one, so a team should study retry rates while piloting on a small part of the codebase.

Model choice is one lever among several. The same pilot measurements identify which parts of the workflow used the most tokens, and the authors advise considering how to make those parts more efficient. They also recommend ordering the checks so that compute-heavy verification signals wait behind cheaper gates and run only after the easier checks pass. Given both the pilot data and the workflow, Claude can carry out much of this analysis alongside the team, the authors say.